**Seeing which network requests a browser tab recorded**

To inspect a tab's requests by method, URL, status, MIME type and timing, the Claude Messages API offers a browser tool that lists them one entry per line. The list covers only what was recorded after the driver attached to that tab and after the previous read. A tab that was open before the driver attached may therefore return nothing even though traffic occurred, so emptiness is not proof of silence there. The tool is named `read_network`, with input typed as `BrowserReadNetworkInput`.

```
BrowserReadNetworkInput
  tab_id: optional string or null
```